**Project per team or workspace per team, if the goal is cost control?**

*Designing our layout for Claude Models on Google Cloud (Anthropic managed). Workspaces look lighter to manage, so I'm leaning that way.*

Choose a project per team when you need to restrict what one team spends. The reason is access: IAM roles granted on a Google Cloud project let the team use every workspace in it. A limit on the mobile team's workspace restricts that workspace only, and the team can still send requests through another one.

Give the team a dedicated Google Cloud project, then set a spend limit on that project's Anthropic organization in the Claude Console. Recent usage can take a few hours to count, so billable requests may briefly continue past the limit.